A freelance wedding photographer keeps her shot ideas in one app, her client meetings in another, and her shopping list on the fridge door. She forgot her sister's birthday last spring and now wonders whether a single tool could hold all of it and work with Claude.

Beckett is a plugin listed in the Claude marketplace, at claude.com/marketplace/plugins/beckett. Its listing describes "notes that organize themselves," and alongside the notes it covers tasks and reminders, a calendar, grocery lists, recipes and meal plans, watchlists, birthdays, and habits. For the photographer, the shot ideas would go into notes, the meetings into the calendar, the fridge list into grocery lists, and her sister's date into birthdays. The recipes she saves for slow weeks and the films she means to see have a place too, under recipes and meal plans and under watchlists.